**Coverage of the Zoom Events API inventory**

The Zoom Events API inventory in the partner-built Zoom plugin (Anthropic's `knowledge-work-plugins` repository) covers 90 endpoint operations, 52 path templates and 17 tags, which are the groups that operations are filed under. Operations per tag are as follows: Attendee Actions 4, Co Editors 2, Emails 2, Event Access 5, Events 6, Exhibitors 6, Files 3, Hubs 5, Registrants 2, Reports 7, Sessions 15, Speakers 5, Ticket Types 8, Tickets 5, Video On-Demand 9, Video On-Demand Registrations 4 and Videos 2.